Anthropic's Excel Demo, an Electron desktop app built on the Claude Agent SDK, works as a reference for several techniques. It shows how to integrate the Claude Agent SDK with a desktop application, how to have Claude assist with data organization and spreadsheet design, and how to use Python scripts to generate complex spreadsheet structures. The app is a demo meant for local development only, so it is something to learn from rather than something to deploy to production or run at scale.